The Anthropic PHP and Ruby SDKs each pair an Anthropic package with an AWS package for Amazon Bedrock's `bedrock-runtime` endpoint. PHP installs `anthropic-ai/sdk` below version 1.0 along with `aws/aws-sdk-php`:

```bash
composer require "anthropic-ai/sdk:<1.0" aws/aws-sdk-php
```

Ruby lists the `anthropic` gem at `~> 1.0` and the `aws-sdk-bedrockruntime` gem in the Gemfile:

```ruby
gem "anthropic", "~> 1.0"
gem "aws-sdk-bedrockruntime"
```